Two minutes of setup is enough to record a user's role, their practice setting and which AI regulatory regimes apply, with the EU AI Act, NIST and state AI laws named as the examples. Triage thresholds for use cases, the format of AI impact assessments (AIAs) and vendor AI positions are left on working defaults. This is the quick option of `cold-start-interview`, the setup skill of the ai-governance-legal plugin in Anthropic's claude-for-legal repository. The quick-or-full choice is its first question, posed in a preamble kept to 3-4 short lines.